# Worked example: allowing hosts as Claude Tag reports them

An admin is setting up a Slack channel where Claude, through Claude Tag, checks a vendor's public API. She doesn't know every hostname the work will touch, and Claude Tag doesn't require her to. Agent Proxy, which forwards requests from Claude's sandbox, blocks any request to a host that nothing allows, and Claude then reports the block in the thread along with the host's name.

**First block.** Claude reports that `example.com` is blocked. The channel's bundle already has a domain entry (a hostname allowed with no credential) for `*.example.com`. That wildcard covers subdomains but excludes `example.com` itself, so she adds `example.com` as its own entry. The reverse also holds: an entry for `example.com` alone wouldn't allow `www.example.com`, because the two are different hosts.

**The retry.** She waits about a minute and asks again in the same thread. Agent Proxy picks up a new entry in roughly that time, and existing threads get it just as new ones do.

**Second block.** The request gets further, but the page loads content from a CDN at `cdn.example.net`. Claude names that host, and she allows it as well. A redirect or a sign-in host would have needed the same treatment.

**A different team's channel.** Later she adds the whole bundle to a second channel where a thread is already underway. Retrying in that thread may not work, because a bundle added after a thread started isn't guaranteed to reach it. She asks the team to begin a fresh thread so the bundle's entries apply.